A partner at a tax advisory practice is asked by her colleagues whether any established professional-information company has put Claude to work for people in their line of business. She wants a named example rather than a general promise.

Thomson Reuters is one. It uses Claude to power CoCounsel, its AI platform, which helps legal and tax professionals synthesize expert knowledge and deliver comprehensive advice to clients. Anthropic featured the company as a customer spotlight in its June 23, 2025 announcement of Citations, an API feature that lets Claude reference the exact sentences and passages it uses from source documents. In that spotlight, Jake Heller, Head of Product for CoCounsel, said, "For CoCounsel to be trustworthy and immediately useful for practicing attorneys, it needs to cite its work."